Collibra's MCP server can create, edit and enrich assets of any type, according to the Collibra plugin's listing in the Claude marketplace. The server connects AI assistants to an enterprise data intelligence platform. Its asset tools include `prepare_create_asset`, `create_asset`, `edit_asset`, `get_asset_details` and `list_asset_types`.